The `worktree.bgIsolation` setting was added in Claude Code v2.1.143. The same release made `claude agents`, the command that opens the research-preview agent view for background sessions, accept `--allow-dangerously-skip-permissions`. A similarly named flag was fixed later: from v2.1.196, the command below showed the bypass disclaimer, where the flag had previously been silently dropped.

```bash
claude agents --dangerously-skip-permissions
```